A long-haul trucker connected three banks to Claude on his laptop at home. Parked at a rest stop with only his Android phone, he wants to see the list of connected banks and can't find the menu he remembers clicking.

The list lives in Personal Finance, Claude's beta feature for viewing linked bank, card, loan, and investment accounts, offered on Pro, Max, and Ultra plans in the US only. The way in depends on the platform. On the web and in Claude Desktop, he would click the three-dot menu ("...") at the top of the Personal Finance page and then click "Manage linked accounts." On iOS and Android, he taps the gear icon instead. That screen is where "Sign in again," "Unlink," and "Unlink all banks" are found.